`web_search` and `code_execution` are server tools on the Claude API, which means that Anthropic's infrastructure runs them and the application needs no handler code. The first searches the web and cites sources; the second runs Python and Bash code in a sandboxed container. Some server tools add usage-based charges on top of token costs, and these two each have their own rates. Web search, for example, charges per search performed, in addition to the request's input and output tokens.